**Runbook: looking after a self-hosted deployment's signing keys**

*Audience:* administrators of an OAuth authorization server that accepts workload authorization grants, the JWTs that a self-hosted Claude Managed Agents deployment signs and exchanges for access tokens.

**First-time setup.** Ask the deployment's operator for the deployment's issuer URL and for the key set at its `jwks_uri`. Trust both for grants. A grant passes the signature check only when it is signed with `RS256`, `ES256`, `ES384`, or `ES512` under the key set that you trust for its `iss`.

**If your server fetches the key set.** Set the cache lifetime to 5 minutes or less.

**If you pasted the key set in.** When a new set arrives, swap in the whole new set at once. Repeat the replacement in any registered client.

**Where a client comes in.** If your server requires a client, the same key set serves it too:

- Register the client with `private_key_jwt` under the deployment's key set.
- Choose an ID that is not the deployment's issuer URL.
- Expect your own issuer URL in the assertion's `aud`, and an `exp` that falls 150 seconds after `iat`.
- Permit the JWT bearer grant type (RFC 7523) and no other.
- Honor a given `jti` a single time.

**Proving that signatures are enforced.** The operator's tests won't show this. They exercise two checks only: `agent_id`, where they expect `invalid_grant`, and `scope`, where they expect `invalid_scope`. Submit a self-signed grant, and a self-signed client assertion if you use a client. Each must be refused because of its signature. Confirm the other untested checks by reading your configuration.